**`tool_result` blocks hold output; they do not make it trusted**

A `tool_result` block is the place for tool output in a Claude API conversation, as opposed to a `system` prompt or a plain user `text` block. Output placed there still counts as untrusted. With async tools, whose results can appear much later than their calls, that covers a call's first result, its late result, and anything that any other tool returns while the call is running.